**Handing a certificate that you issued to the tunnel proxy**

Mode 0600 and owner 65532:65532 are what `tls.crt` and `tls.key` get when they go into `data/` for the proxy of a Claude Enterprise MCP tunnel on Docker Compose:

```bash
sudo install -m 0600 -o 65532 -g 65532 /path/to/tls.crt /path/to/tls.key data/
```

Two things precede that copy, which you run from the deployment directory. The certificate has to pass its check, and a failure means that you stop there. The `setup` service also has to be removed from `docker-compose.yaml`. Together these steps complete the "Your own server certificate" option.